**Q: I renamed a background session, and later it was back to its original name. Is renaming only temporary?**

It was reverting because of behavior that Claude Code v2.1.202 fixed. Before that release, when the supervisor stopped and restarted a background session's process, the session went back to the name it was dispatched with. The supervisor is what manages those processes.

From v2.1.202, a name set with `/rename` or `Ctrl+R` on a background session persisted across such a stop and restart. The name appears on the session's row in agent view, the screen opened with `claude agents`. Because agent view is in research preview, keyboard shortcuts may change.